**File checkpointing and subagent edits (Claude Agent SDK)**

File checkpointing, the Claude Agent SDK feature that tracks file changes in a session so they can be rewound, doesn't track edits that a subagent applies. A skill with `context: fork` that runs in the foreground is the exception, and its edits are tracked. When `rewindFiles()` (TypeScript) or `rewind_files()` (Python) runs, untracked subagent edits are reverted only in files that the main conversation had already edited. Use git to revert the subagent's edits in all other files.